**Q: Swagger Contract Testing plugin: which skills come with it?**

Seven skills are included in Swagger Contract Testing, the Claude marketplace plugin for PactFlow and Pact contract testing: asyncapi-generator, asyncapi-parser, drift-testing, oas-generator, openapi-parser, pact-coverage and pactflow. Two of them, oas-generator and asyncapi-generator, write an API spec from a codebase when none exists. Another two, openapi-parser and asyncapi-parser, read specs and generate Drift test cases. The drift-testing skill verifies API implementations against OpenAPI specifications with the Drift CLI, pact-coverage finds what existing Pact consumer tests leave unexercised, and pactflow is the expert assistant for PactFlow and Pact topics.